**Could I get a starter Python function for processing Claude's file-editing requests? I'll fill in the disk logic myself.**

Here is the skeleton for the text editor tool (`str_replace_based_edit_tool`, type `text_editor_20250728` for Claude 4 and later models). `tool_call` is a `tool_use` block from a Messages API response in the Python SDK.

```python
def handle_editor_tool(tool_call):
    input_params = tool_call.input
    command = input_params.get("command", "")
    file_path = input_params.get("path", "")

    match command:
        case "view":
            # Read and return file contents
            pass
        case "str_replace":
            # Replace text in file
            pass
        case "create":
            # Create new file
            pass
        case "insert":
            # Insert text at location
            pass
```

It pulls `command` and `path` from the block's `input`, then branches four ways. Replace each `pass` with your file operation. The tool reaches your local filesystem, so also validate paths against directory traversal, back up before changes, handle errors gracefully and check permissions.